# Questions and Answers: Streams and Subscriptions in Stateless MCP

These answers concern the Model Context Protocol (MCP) design in SEP-2575 (created 2025-06-18, status Final), which replaces the initialization handshake with stateless alternatives.

**If requests are self-contained, why does the proposal say only "by default"?**
Because SSE streams exist. Client-initiated and server-initiated streams alike tend to carry several requests within one stream's context, which keeps MCP from being entirely stateless.

**Does every implementation have to deal with that complexity?**
No. Streams are optional, and each one is bounded by a single HTTP request. The cost appears only where the situation calls for a stream.

**How does a `subscriptions/listen` subscription end when the server wants to stop?**
As accepted, the SEP said a subscription had no natural completion result. That was superseded after finalization by PR #2953, which defined a `subscriptions/listen` result for server-initiated graceful closure. Servers SHOULD send the result before closing the stream.

**Was `subscriptions/listen` considered for carrying client identity?**
Yes, as one possibility in an open question. The SEP asked whether `clientInfo` should be sent through a different mechanism, for example only via `subscriptions/listen`, or remain a separate per-request `_meta` (metadata) field, or be merged into `ClientCapabilities`.

**Why was merging not an obvious choice?**
One combined field would cut overhead when client metadata travels with each request. However, `clientInfo` (type `Implementation`) exists for identity and UI, whereas `clientCapabilities` (type `ClientCapabilities`) exists for feature negotiation, and the SEP treats them as separate fields.